**Effort in a Claude Opus 5.6 request**

Effort, sent to the Claude API as `output_config.effort`, has more influence than any other setting on how much Claude Opus 5.6 thinks. Its default is `medium`, which is also the recommended starting point. A level that was tuned on Claude Opus 5.5 doesn't carry over exactly, because the same level produces a different amount of thinking on Claude Opus 5.6. Calibration therefore means running several levels, `low` among them, on the application's own tasks and comparing quality, tokens, and cost per task.